`forceLoginGatewayUrl` affects Claude Desktop's Code tab in a new way as of Claude Code 2.1.300. When it names an Anthropic-operated gateway that serves the session's hostname, the Code tab applies managed settings. One condition comes with this behavior: the named gateway must be reachable at start.